**What a correct fraud-review run must produce**

A run of the Claude Cookbook MongoDB Atlas fraud-review agent on Claude Managed Agents counts as correct only under several conditions. All five lanes must be decided: `clean_approve`, `clear_reject`, `high_value`, `ring` and `structuring`. Each pending transaction needs exactly one decision, and at least one `escalated_to_human` audit event must exist. When `AUTO_APPROVE` stands in for the human reviewer, the seeded override on `txn-review-struct` has to appear; an interactive run may show zero overrides. The Python notebook enforces these rules with its self-check asserts, which print `self-check OK` on success. It collects the decided lanes this way, with `coll` as the `transactions` collection:

```python
decided_lanes = {coll.find_one({"transaction_id": d["transaction_id"]})["lane"] for d in decisions}
```